**Our dashboard counts a "rescued" request whenever `fallback_message` shows up in the Claude response. Is that the right signal?**

It's half of the signal. With server-side fallback (beta `server-side-fallback-2026-07-01` on the Messages API), an entry of type `fallback_message` in `usage.iterations` proves that a fallback model ran. It doesn't prove that the model answered, since a fallback model can decline too. Pair it with `stop_reason`:

- `fallback_message` present and `stop_reason` other than `refusal`, such as `end_turn`: the fallback model answered.
- `fallback_message` present and `stop_reason` equal to `refusal`: the fallback model ran, but your app got a refusal.

Count only the first combination as rescued, or the dashboard will report declined requests as successes.